The review-reputation skill's example report, part of Anthropic's small-business plugin, has a "Reviews needing a response" part that lists unanswered reviews oldest first. For Okonkwo Mechanical there are three Google reviews: three stars on Jun 18, one star on Jul 12 and five stars on Jul 20. Each comes with a draft reply in the owner's voice, signed Ray, and ends with the prompt "Post this, edit it, or skip it?" Ray approves all three, one at a time.